Letting users apply an AI tool to new applications in hours rather than weeks is the design aim behind several features that Banner Health has shipped. They include a prompt library, a prompt improver, document upload and Bedrock Knowledge Bases. Banner's teams added them while iterating with monthly releases on the health system's Claude-powered platform, BannerWise.